**Sorting support tickets and refactoring a module need different settings**

Labeling a short support ticket is simple and should be fast; refactoring code as an agent calls for sustained reasoning. Claude handles both with a single model by varying token spend. The quick job suits the lowest level, where latency and cost can drop significantly, while agentic coding and complex reasoning gain from going higher. Because the impact differs across task types, run real examples at candidate levels before launch. The control being tuned is the `effort` parameter, and its lowest level is `low`.